Context size and output length cannot decide between Claude Haiku 5.5, Sonnet 5.6, Opus 5.6, Fable 5.2 and Mythos 5, since each offers 1M tokens of context and 128K of output. Price can. Per million input and output tokens, Haiku 5.5 starts from $0.10 / $0.50, Sonnet 5.6 is $2 / $10, Opus 5.6 is $4 / $20 and Fable 5.2 is $8 / $40. The top rate, $10 / $50, belongs to Claude Mythos 5, which also requires verification.